**Is there a test or anything to earn at the end of the advanced MCP course?**

*Question:* Hi! I'm pretty new to Claude Academy and I'm thinking of working through the advanced Model Context Protocol course. I like having some way to check what stuck. Does it just stop after the last topic, or is there something at the end?

*Answer:* It finishes with an assessment. The last of the three parts in "Model Context Protocol: Advanced Topics" is called "Assessment and next steps". It includes a quiz titled "Assessment on MCP concepts", where MCP stands for Model Context Protocol, and it also includes a completion badge. This closing part comes after "Core MCP features" and "Transports and communication" in the Claude Academy course outline.